Priya has built a server that lets Claude look up bookings for a chain of climbing gyms. Before she puts it in front of customers, she wants to try it inside the actual Claude app, and she has spent an afternoon looking for a sandbox copy of Claude to point it at.

No such copy exists: Claude has no separate staging environment for connectors. A developer tests an MCP (Model Context Protocol) server against the real Claude client by adding it to Claude as a custom connector, which is a connector added by the server's URL rather than from a directory listing. That testing happens in production. Priya adds her server's URL as a custom connector, tries it the way her users will reach it, and submits it to the Connectors directory afterwards. On Team and Enterprise plans, an Owner adds the custom connector for the organization.